# Decision guide: `messages.create()` or `messages.stream()` for Claude replies

The Anthropic Python SDK offers two ways to get a reply from the Claude Platform Messages API. They differ in when your app receives the text.

**Is a person waiting to read the reply?** With `client.messages.create()`, the call returns only after Claude has written everything, and that wait can run to several seconds. With `client.messages.stream()`, text arrives a few words at a time and the person can read along as Claude writes. How long each takes varies between requests.

**How much code changes?** The arguments stay the same. The call moves into a `with` block, and a loop over `stream.text_stream` displays the text. The client takes its key from the `ANTHROPIC_API_KEY` environment variable.

```python
import anthropic

client = anthropic.Anthropic()
question = "Explain what a load balancer does, in three short paragraphs."

with client.messages.stream(
    model="claude-opus-5-5",
    max_tokens=1024,
    messages=[{"role": "user", "content": question}],
) as stream:
    for text in stream.text_stream:
        print(text, end="", flush=True)
```

**What should `max_tokens` be?** This value limits the length of a reply. Claude Opus 5.5 (`claude-opus-5-5`) counts any thinking it does before answering against the same limit, so leave room for the thinking as well as the answer.

**What new work does streaming bring?** A success status does not confirm that a streamed reply arrived in full. The API sends its 200 status when the stream begins, ahead of any text, so an app that looks only at the status will miss a connection that drops midway. A streaming app has to catch the errors an interruption raises.